The **Channels** tab on the Claude Tag admin page (`claude.ai/admin-settings/claude-tag`, under **Claude's access**) decides where a change applies. Claude Tag is Claude working in Slack channels on Team and Enterprise plans. Selecting **Slack** changes how Claude works in every workspace and channel, while selecting a workspace or a channel changes that one place. Each workspace or channel inherits what is set above it. Its own instructions and access are added to the inherited ones, and its own model replaces the inherited model.